An on-call engineer switched off a telemetry feed while the receiving collector was being rebuilt. The rebuild is done, and he wants to probe the collector before switching the feed back on. He worries that a probe might re-enable it or alter its health record.

Neither happens with the Claude API's test endpoint for telemetry destinations, the OpenTelemetry destinations registered for an organization:

```
POST /v1/organizations/telemetry_destinations/{destination_id}/test
```

The call sends one test span named `anthropic.test` and reports the destination's answer. A disabled destination can be tested too, so he doesn't have to enable it first. Testing does not change the destination's configuration, `state` or `delivery_health`, which means it stays disabled after the probe. When he is satisfied, changing its state is a separate call, `POST /v1/organizations/telemetry_destinations/{destination_id}`.